`full` is the value Claude for Manufacturing uses when a plant puts off deciding how its nonconformance reports (NCRs) and 8Ds should be laid out. The other choice, `summary-first`, leads with a summary and places the detail behind it. Anthropic's plugin settles this with a single optional question during onboarding, known as report depth.